# How to Control Version Drift in an Electron Integration of the Zoom Meeting SDK

This procedure follows the control strategy given by the Zoom plugin, a partner-built Claude plugin in the anthropics/knowledge-work-plugins repository on GitHub. The advice lives in the file `partner-built/zoom-plugin/skills/meeting-sdk/electron/troubleshooting/version-drift.md`. It addresses a risk that the plugin states directly: integrations of the Zoom Meeting SDK that run on Electron are sensitive to drift in their dependencies, that is, to dependencies changing from the versions that were tested.

**Step 1: Pin what you tested.** Fix both the Electron version and the SDK version to ones you have tested. The advice covers the two together.

**Step 2: Write the combinations down.** Maintain a compatibility matrix, a table of versions that work with one another, and keep it in your project docs.

**Step 3: Rebuild and smoke test whenever the runtime changes.** A smoke test is a quick check that the basics still function. The guide asks for a rebuild and a smoke test on every runtime change.

**Step 4: Run regression tests on callbacks and error codes.** A regression test confirms that behavior which worked before still works. The guide names five areas that these callback and error-code tests should cover:

1. Join
2. Start
3. Audio
4. Video
5. Share

Steps 1 and 2 concern which versions the project uses and how they are recorded. Steps 3 and 4 concern building and testing the integration.